Prompt caching on Claude Platform lets the API resume from a stored prefix of the prompt, which cuts processing time and cost for repeated content. It has no effect on output token generation. The response that comes back is identical to the one that the request would get if prompt caching were not used, so adding `cache_control` to a Messages API request does not change what Claude writes.